"Quantities for the model" is a table that the integrator prompt of Anthropic's Clinical Trial Forecast skill asks its agent to place at the end of a report section's synthesis. The requirement is conditional: it applies where that report section feeds a quantitative model. The table has five fields, which are quantity, best estimate, plausible range, basis/citations and confidence. The prompt is in the anthropics/life-sciences repository at `clinical-trial-forecast/prompts/integrator.md`.